**JSON validation and bursty tool streaming**

The Anthropic API's JSON validation, which is on by default for streamed tool arguments, affects when data arrives. Chunks that Claude has generated are held back until they form a complete, valid top-level key-value pair, and then they are sent together. To the application this looks like a delay followed by a burst of text, even though streaming is enabled. The pattern repeats for each top-level key in the tool's arguments.